**Q: I'm busy and hate clicking through approvals. What happens if I tell Claude to "just do all of it" when the ad-manager skill hands me a list of ad changes?**

The skill still has Claude ask for one confirmation, tied to a number. The ad-manager skill in Anthropic's Small Business plugin normally asks for a separate yes on each change. When an owner says "just do all of it," it tells Claude to restate the total dollar impact in a single line and get a yes on that figure specifically. Its sample line reads: "that's USD 860 saved and USD 460 added, net saving USD 400 a month, four changes. Confirm?" That line gives the amount saved, the amount added, the monthly net and the number of changes.